Nine codes can fill the `type` field of a FHIR Bundle. Two pairs match a request with its response: `transaction` with `transaction-response`, and `batch` with `batch-response`. The remaining five are `document`, `message`, `history`, `searchset` and `collection`. This value set for Bundle.type is recorded in the fhir-developer-skill, a skill in Anthropic's Claude for Healthcare plugin hosted in the anthropics/healthcare GitHub repository.